After a long conversation is compacted, the remaining record should still show what the user wanted, what is finished, what was rejected, what is in progress, what is left to do and which details must stay exact. The Claude Cookbook's session memory compaction example, run in Python with `claude-sonnet-4-6`, covers these under User Intent, Completed Work, Errors & Corrections, Active Work, Pending Tasks and Key References. In its detective story, rejected plot ideas appear under Errors & Corrections, while addresses and the timeline sit under Key References. Together the six headings organize the session memory summary.